Batch results on the Claude API come back asynchronously, within 24 hours. The 24-hour figure is an expiry and not an SLA (service-level agreement), so it should not be read as a promised delivery time. For that reason batch processing fits unattended jobs such as backfills, while user-facing work should stay on synchronous requests.